An investor who sits on several boards reads dozens of papers the night before meetings. She is tired of hunting through pages to learn what management actually proposes, and she asks a portfolio company to put the answer at the top.

The company's team can borrow from the `strategic-brief` command, a prompt file in the chief of staff agent example of Anthropic's claude-cookbooks repository. Its first section is an Executive Summary, and the command asks Claude for two items there:

```markdown
## Executive Summary
- Key recommendation (1-2 sentences)
- Critical metrics impact
```

The key recommendation is limited to one or two sentences, so the proposal is stated briefly before any supporting analysis. The second item reports the impact on critical metrics. The longer material, including the Financial Analysis and the Talent Perspective, comes in the sections after the summary, which leaves her two questions answered at the opening of the brief.